# Worked example: revising a PTO policy with handbook-updates

Suppose an employer wants to reword the PTO section of its handbook and uses the handbook-updates skill from Anthropic's employment-legal plugin. PTO is the skill's own example of ripple effects: a change there affects the final pay calculation, the leave policy cross-reference and three state supplements. The skill exists to catch those effects before they become inconsistencies.

**The change and the diff.** Claude is told to establish the section (PTO), the new wording, and whether the reason is a legal requirement, a policy decision or cleanup. It then reads the current section and shows old against new:

```diff
- [old language]
+ [new language]
```

**Cross-references.** Next comes a search of the handbook for three things: other policies citing the PTO section, defined terms that the section uses or defines, and state supplements that modify it. A line such as "see the PTO policy for accrual rates" is the kind of citation to find. Any reference that stops making sense under the new wording gets flagged.

**State supplements.** For every supplement listed in the plugin's CLAUDE.md, the skill poses three questions. Does it modify the PTO section? Does the revision leave it obsolete, wrong or incomplete? Does a state that needed no supplement before now need a new one?

**Promise check.** If the new PTO language gives employees less than the old version promised, the skill has Claude raise a flag with a jurisdictional risk note. The instruction is explicit on the limit: "Flag this. Don't block it — but flag it."